**Format of an author record in Claude Cookbooks' `authors.yaml`?**

Each record in the anthropics/claude-cookbooks `authors.yaml` file uses the author's GitHub username as its key and holds three fields. `name` is the full display name. `website` is either a GitHub profile URL or a personal website. `avatar` defaults to `https://github.com/<username>.png`. The repository's `add-registry` command, which tells Claude how to list a new notebook, gives this template for use only when the author is new:

```yaml
github-username:
  name: Full Name
  website: https://github.com/github-username
  avatar: https://github.com/github-username.png
```

Here `github-username` stands in for the real username, both as the key and inside the two URLs.